**Q: I searched our Agent SDK project for the latency settings I wanted to tune and can't find half of them. Am I missing something?**

Probably not. When a Claude application runs on a framework such as the Agent SDK or Managed Agents, the framework sets many of the latency levers, the changes that can shorten a wait. Your own code controls only some of them.

The platform is a second filter, since the available levers differ from one platform to another. Before planning any tuning, note which platform the application runs on, then sort the levers into those your code controls and those the framework sets. Direct your effort at the first group.